**Q: A teammate says Claude Fable 5, Fable 5.1, Mythos 5 and Mythos 5.1 are all priced identically, so one config entry covers them. True?**

Four of the five rates match, but one does not. All four models cost $10 per million tokens (MTok) for base input, $12.50 / MTok for 5-minute cache writes, $20 / MTok for 1-hour cache writes and $50 / MTok for output.

The split is in cache hits and refreshes, the charge for reading a prompt prefix from the prompt cache. Claude Fable 5.1 and Claude Mythos 5.1 charge $0.25 / MTok, while Claude Fable 5 and Claude Mythos 5 charge $1 / MTok, four times as much. Your config needs at least two entries. Both Mythos models are limited availability, restricted to organizations verified through Anthropic's verification programs.